"Open" is a state that async tools in Claude Managed Agents (beta, select models) assign to tool calls and to scripts, the short programs an agent writes to call tools. For a call, it lasts until a result exists. For a script, it lasts until the server ends the script, or until the code has completed and no call from that script is open. One call without a result is enough to keep a finished script open, unless the server ends it.